Yuki maintains an MCP client for a design studio whose project files have Japanese names. Reading one of them means putting its address in a request header, and her workaround was to strip out the Japanese characters.

Stripping leaves a header that no longer matches the request body. The Model Context Protocol (MCP) Streamable HTTP transport, version 2026-07-28, solves the problem with encoding. The `Mcp-Name` header carries `params.name` or `params.uri` on `tools/call`, `resources/read` and `prompts/get` requests. Tool and prompt names are held to header-safe characters only at the SHOULD level, so unsafe names can occur. The Base64 rule used for `Mcp-Param-{Name}` headers covers `Mcp-Name` as well. A name or resource URI outside the safe set is Base64-encoded from its UTF-8 form and sent as:

```text
Mcp-Name: =?base64?{Base64EncodedValue}?=
```

Yuki keeps the full URI and encodes it this way for the header.